Mei operates an MCP server that remembers nothing between requests, and she likes how simple that is to run. A new tool now has to post updates to users' accounts on an outside messaging service, and she asks where the tokens for those accounts will live.

They live on her server. In the Model Context Protocol (MCP), URL mode elicitation sends a user to an external URL, where the user can authorize the server with a third-party service. The 2026-07-28 specification makes the MCP server responsible for storing and managing the third-party tokens obtained this way, so in this case the server must be stateful. Handing the tokens to the MCP client is not allowed.

Mei needs token storage that is bound to each user's identity and protected against unauthorized access. URL mode was introduced in `2025-11-25`, and future revisions may change it.